**Q: I used Claude for parts of a report and want to add a note saying so. Is there a name for that kind of note, and what is it supposed to do?**

The note is called an AI diligence statement. It openly acknowledges the role AI played in a piece of work, and it pairs that acknowledgment with your commitment to take responsibility for the final output. A helpful comparison is the methods section of a research paper, applied to your collaboration with AI. A reader should come away knowing three things: what the AI did, what you did yourself, and how you verified the result. For your report, that means describing Claude's part, your part, and the checks you ran.